**`releaseChannel` in Claude Desktop**

`releaseChannel` is the configuration key that selects which stream of releases a Claude Desktop device follows in a third-party (3P) deployment. It has two values. `stable` is the default, and devices on it take each release as it rolls out. `staggered` is the slower channel, where releases arrive later. The key does nothing on Linux, and it does nothing for copies of the app installed from the Microsoft Store.